**My Claude API agent has a cache marker on the system prompt plus automatic caching for the chat. To switch to one-hour caching, which of the two do I edit?**

Edit both. The explicit marker and the top-level `cache_control` field each default to a 5-minute TTL (cache lifetime) independently:

```json
{
  "cache_control": {"type": "ephemeral", "ttl": "1h"},
  "system": [
    {"type": "text", "text": "<static prefix>", "cache_control": {"type": "ephemeral", "ttl": "1h"}}
  ]
}
```

Changing only the top-level field puts a 1-hour automatic entry after a 5-minute system marker, which violates the rule that longer TTLs come first. Changing only the system marker is permitted: a 1-hour marker followed by a 5-minute conversation tail keeps the longer lifetime in front, though the tail then stays on 5 minutes.